**Are `session.status_idle` and `session.thread_status_idle` interchangeable in Claude Managed Agents? I've been handling them in one branch.**

They need separate branches. Anthropic's TypeScript reference loop checks `stop_reason.type` on both but acts at different scopes:

```typescript
case "session.thread_status_idle":
  if (event.stop_reason.type !== "requires_action") dropThread(event.session_thread_id);
  break;
case "session.thread_status_terminated":
  dropThread(event.session_thread_id);
  break;
case "session.status_idle":
  done = event.stop_reason.type !== "requires_action";
  if (done) calls.clear();
  break;
```

At session level, any reason other than `"requires_action"` ends the turn and clears every pending call. At thread level, `dropThread` deletes only the calls with that `session_thread_id`, and a terminated thread gets the same treatment. The thread cases exist because, when the server closes a subagent's call, the stream can show nothing more than the thread's status.